Radiomics or model training work that needs DICOM imaging series from public cancer imaging collections can use `tcia-database`, a skill sourced from The Cancer Imaging Archive. Searches for somatic mutations, the Cancer Gene Census, mutational signatures or fusion events go to COSMIC through `cosmic-database`, for which institutional authentication is required. These two Python skills make up the oncology group in Claude Science, Anthropic's agentic research app, and apply once enabled.